Printing the output and exit code of code that Claude ran uses identical fields in both result block types of the Anthropic Go SDK: `Stdout` and `ReturnCode` on `b.Content`. The check that comes first is what differs. A readable result is typed `"code_execution_result"` in a `CodeExecutionToolResultBlock`, whereas the bash block uses `"bash_code_execution_result"`. Both strings are compared against `b.Content.Type`.

```go
switch b := block.AsAny().(type) {
case anthropic.CodeExecutionToolResultBlock:
    if b.Content.Type == "code_execution_result" {
        fmt.Println("stdout:", b.Content.Stdout, "exit:", b.Content.ReturnCode)
    }
case anthropic.BashCodeExecutionToolResultBlock:
    if b.Content.Type == "bash_code_execution_result" {
        fmt.Println("stdout:", b.Content.Stdout, "exit:", b.Content.ReturnCode)
    }
}
```